**Locked out of Claude after a domain claim**

A person can lose access on both sides during a Claude Enterprise domain claim: their personal Claude account is deactivated when the 30 days run out, and the Enterprise workspace won't let them sign in. The cause is that they were never added to the organization's identity provider (IdP), and the fix is for IT to add them. To prevent it, admins put everyone who needs access into the IdP ahead of enabling the claim, then check that no affected user is still missing before the deadline arrives.